A freelancer has a working Python script that calls Claude on Vertex AI, but it produces nothing until the whole answer is ready. He wants the output in pieces, with as small a code change as possible. Basic response streaming in the Python SDK takes one extra argument: he adds `stream=True` to the `messages.create` call and iterates over the events that come back.

```python
stream = client.messages.create(
    model=model,
    max_tokens=1000,
    messages=messages,
    stream=True
)

for event in stream:
    print(event)
```

Here `client` is his SDK client, `model` holds the model name, and `messages` is the list containing his user message. The loop prints every event, not just the generated text. The text itself is inside the ContentBlockDelta events, while other events such as MessageStart and MessageStop mark the beginning and end of the message.